**Q: We agreed to judge our Claude app's speed at p90. Where do I get that figure for each configuration in my eval hill-climb?**

Compute it yourself from `results.jsonl`. The latency column in the hill-climb report is a mean, so it does not give you p90 or any other percentile. Read `latency_s` from each row and calculate the percentile you chose, for example in Python:

```python
import json, statistics

with open("results.jsonl") as f:
    values = [json.loads(line)["latency_s"] for line in f]

p90 = statistics.quantiles(values, n=100)[89]
```

Run this on each configuration's results and compare the configurations on those values, leaving the report's mean out of the decision.